`.claude-plugin/plugin.json` is the manifest of a Claude Code plugin, and Claude Tag checks its count and location when an admin uploads a `.zip` or `.plugin` archive in organization settings. Two conditions cause rejection at upload. One is an archive containing more than one `.claude-plugin/plugin.json`. The other is a manifest located somewhere besides the archive root or a single top-level folder, such as two folders deep at `a/b/.claude-plugin/plugin.json`.